**Q: Network engineer here. To keep Claude Desktop on our own inference provider, can I just block Anthropic's hosts at the gateway?**

Don't block them outright, because Claude Desktop needs `api.anthropic.com` and `claude.ai`. Handle the network in two parts. At your firewall or secure web gateway, block inference endpoints other than your provider's. For the two hosts the app needs, use tenant restrictions to limit them to your Claude organizations, and include the organization that uses the Enterprise Admin Console among them. These network controls still apply when a user stops using your console settings, for example after signing out or setting up their own inference provider in the app.